**Sending a gateway token and an API key together from PHP**

One credential per request is what the Claude API expects, yet a gateway in front of it may need a token of its own while the API needs a key. With the PHP SDK for API version `2026-10-21`, three steps cover this case. Give the gateway's token to the client constructor, as in `new Client(authToken: $token)`. Configure the gateway to drop its `Authorization` header before it passes the request on, so that only the key remains. Attach that key through a middleware that sets the `X-Api-Key` header.